**Telling tool executions apart from requests in a trace**

A weather assistant asks Claude a question, runs a forecast lookup tool, then sends another request. To see the lookup as its own entry in a trace, separate from the two requests, the developer can rely on OpenTelemetry tracing in the Anthropic SDK. The condition is that the tool runner is what runs the tool use. In that case the SDK can emit a span for the tool execution as well as a span for each request it sent.